Some of the reasons that Claude attaches to routed tickets at a music-streaming service are helpful, say the team leads, while others seem beside the point. The developer has only these hallway opinions and wants a number that can be followed.

The fitting metric is the explainability score. In ticket routing with Claude, it evaluates the quality and relevance of Claude's explanations for its routing decisions. Those short explanations help a team trust the automation and adjust it when needed, so they are worth grading.

Human raters do the scoring. The developer gives team leads a batch of tickets, each with its route and explanation, and they mark every explanation on a scale, for example 1–5. She then averages the marks. On that scale, the goal is an average score of 4 or higher.